"Designed to," "seeks to," and "historically has" are the preferred replacements when an advisor's draft states an outcome with "will." A sentence saying that something "will grow" or "will outperform" gets flagged for rework under this rule. The guidance comes from the language red flags in the SEC compliance checklist, a July 2026 reference file that belongs to the compliance skill of Claude for Financial Advisors, a plugin from Anthropic.